Financial services teams that want AI agents to automate painful workflows, delight customers and keep ahead of compliance requirements are told by Anthropic that two ingredients cover everything they need: the intelligence of Claude and the infrastructure of AWS. Anthropic says that its guide had already shown comparable teams using agents for those three purposes. This summary and the Claude-plus-AWS claim both appear in the final chapter of Anthropic's financial services guide to building autonomous AI agents, numbered Chapter 08 and titled "Getting started."